**Q: I restarted the server for the Claude Agent SDK Simple Chat App and every conversation vanished. Did I break something?**

Nothing is broken. The Simple Chat App demo holds its chats in `ChatStore`, which is an in-memory store, so all chats are lost when the server restarts.

For production use, replace `ChatStore` with a database so that chats have persistent storage. There is a related step to plan for as well. The Claude Agent SDK maintains internal state for multi-turn conversations, so if you want Agent Sessions to persist across restarts too, you also need to persist and restore the SDK's conversation transcripts and keep that state synced with your storage.